A script that clears a project's Claude Code state can skip the confirmation prompt of `claude purge` by adding `--yes`:

```bash
claude purge ~/work/my-repo --yes
```

If you would rather go through the deletion plan item by item, pass `-i`. To see what would be removed, and why each item made the list, while leaving every file in place, preview the plan with `--dry-run`. Replace `~/work/my-repo` with your project's path.